Claude Code self-hosted environments, which run sessions on an organization's own infrastructure, came with stated availability limits when Anthropic announced them on Aug 6, 2026. They were in public beta on Team and Enterprise plans, and they were off by default. At that time they were not available to organizations using zero data retention.